Set directly on the request params, `cache_control(CacheControl::ephemeral())` enables Claude API prompt caching with no individual block marked. The Rust SDK (the `anthropic` crate, in beta) sends the setting, and caching extends up to the last cacheable block. Afterward, `message.usage.cache_read_input_tokens` on the response shows how much was read from the cache.

```rust
use anthropic::types::messages::CacheControl;

let params = params.cache_control(CacheControl::ephemeral());
let message = client.messages().create(params).await?;
println!("Read from cache: {:?}", message.usage.cache_read_input_tokens);
```